SEP-1686, titled Tasks, is a Model Context Protocol (MCP) enhancement proposal created on 2025-10-20. It has Final status and is kept as a historical record of the experimental tasks feature shipped in the `2025-11-25` specification, so later protocol changes are not reflected in it. The proposal reviewed use cases that Amazon had seen internally and with customers, including code migration, test execution, deep research and multi-agent systems. It concluded that MCP deployments of these kinds have a real production requirement for a mechanism that actively tracks tool calls and defers their results.